# Troubleshooting: 400 error when sending `thinking: {"type": "disabled"}`

**Symptom.** A Claude Messages API request that turns thinking off fails with a 400 error, often after a change of model or of effort. Effort is the `output_config.effort` setting (`low`, `medium`, `high`, `xhigh` or `max`) that controls token spending.

**Cause.** Whether thinking can be disabled depends on the model and, for some models, on the effort level.

| Model | When `"disabled"` is rejected |
| --- | --- |
| Claude Sonnet 5.6 | At every effort level; the type `"between_tools"` is rejected too |
| Claude Opus 5.5 | At every effort level, because adaptive thinking can't be turned off |
| Claude Opus 5 | At `xhigh` or `max`, or with a per-message effort change |
| Claude Haiku 5.5 | At `xhigh` or `max`, or with a per-message effort at a different level |

**Fixes by model.**

- Claude Sonnet 5.6: drop the `thinking` field (`Thinking` in C# and Go). A workload that used to run with thinking off should start at `low` effort.
- Claude Opus 5.5: stop sending the disabled type, and use effort as the primary control for reasoning and cost.
- Claude Opus 5: omit the field or send `thinking: {"type": "adaptive"}`.
- Claude Haiku 5.5: thinking is on by default and counts toward `max_tokens`. Disabling it is accepted at `high` or below, and lowering effort is another way to get less thinking. At the two top levels, omit the field or request adaptive thinking.

This request body for Claude Haiku 5.5 at `xhigh` avoids the error:

```json
{
  "model": "claude-haiku-5-5",
  "max_tokens": 4096,
  "thinking": {"type": "adaptive"},
  "output_config": {"effort": "xhigh"},
  "messages": [{"role": "user", "content": "Compare two caching strategies"}]
}
```